Sending data anywhere other than the system being connected disqualifies a community MCP server. Even a server that passes this test cannot be wired in until a named role on the customer's side owns its security review. Both requirements come from the checklist that Claude for Manufacturing's custom-connector skill applies at Tier 2 of its seven-tier access ladder, the rung for community or third-party servers.